**Why a sandboxed command can't read an SSH or cloud login**

A command that runs in the Claude Code sandbox and can't reach a saved SSH, cloud or similar login may be meeting the default set on December 9, 2026, when version 2.1.341 hid those logins from sandboxed commands. Claude Desktop was partly exempt, since the hiding was paused there in most setups. When only one login is needed, permit it through `sandbox.filesystem.allowRead`. To make every saved login readable again, give `sandbox.credentials.preset` the value `"none"`.